The MCP Apps Working Group, owner of the official Model Context Protocol (MCP) extension for interactive user interfaces, coordinates cross-cutting topics with three other MCP groups. It works with the Registry WG on app discovery, distribution, and metadata. With the Agents IG it addresses interactive UI within agentic flows and task lifecycles. The SDK WG is its partner for per-language SDK support and SDK consistency outside the TypeScript reference implementation.